# Troubleshooting: Claude with Messages and Apple Notes

**Claude cannot see my threads or save a note.**
Check that both extensions are installed in Claude for Desktop on a Mac. If the app itself is missing, download it first. Then go to Settings, search for "Extensions", click that result, and choose "Browse extensions". The two to install are "Read and Send iMessages" and "Read and Write Apple Notes".

**I tried to turn a thread into a note from my phone.**
That job belongs to the desktop app's extensions on a Mac. The Claude mobile app on iOS or Android works with the device's system apps for other tasks: it drafts messages, emails and calendar events and finds locations. It can draft a new message, but reading an existing Messages thread and writing the Apple Note runs on the Mac.

**Claude is not looking up recipes or reviews online.**
Confirm that Web Search is turned on in the chat bar.

**There is no Web Search toggle in my chat bar.**
The new Claude experience has none. Nothing needs switching on there, since Claude searches the web when a search helps.

**The saved note is poorly spaced, too long or hard to read on a phone.**
Apple Notes may need a different structure than a normal file output. State three formatting wishes in the prompt: HTML breaks for spacing between lines and sections, abbreviations for brevity, and priority for quick-reference information so the content displays well on mobile. This wording covers the first two:

```text
To ensure correct formatting in my notes, use HTML tags to
create natural line breaks. Use abbreviations and concise
language so the note isn't overly long.
```